Being refused access because of a HIPAA setting depends on the organization's configuration. On Claude Models on Google Cloud (Anthropic managed), any organization with HIPAA readiness switched on is ineligible for the beta Enterprise Frontier Safeguards. Merely having a Business Associate Agreement with Anthropic is no barrier there. That allowance doesn't hold everywhere, since on two other platforms the agreement by itself excludes the feature.